**Status check: streamed thinking summaries, stability and data retention**

*Q: Two things. Is streaming a summary of Claude's thinking still experimental? And what's its zero data retention standing?*

It's not experimental. Streaming thinking summaries, which you request by setting `display` to `"summarized"` in the `thinking` parameter of a streamed Claude API call, has stable status.

On retention, the feature is eligible for zero data retention, usually shortened to ZDR. That eligibility has one qualifier: restrictions apply to Covered Models. So don't read "eligible" as unconditional for every model. Check whether the model you call is a Covered Model and what those restrictions are before you count on ZDR for it.